Limiting what an IAM principal can read on Claude Platform on AWS takes a custom policy that names just the required actions, used in place of a broad managed policy. The breadth comes from the wildcards `Get*` and `List*`, which open every API resource to reading apart from those under Safety Cases. Three managed policies carry these wildcards: `AnthropicReadOnlyAccess`, `AnthropicInferenceAccess`, and `AnthropicLimitedAccess`.